**Q: I assumed putting `*` in `allowedEgressHosts` only widens the list of reachable sites. Does it change anything about proxying?**

Yes, it turns off a filter. In Claude Desktop on 3P, task commands run in the sandboxed shell, an isolated environment. While `allowedEgressHosts` holds a list of hosts, those commands reach the network only through a filter inside the sandbox, and a program that ignores proxy variables has no route around it.

Once the list contains `*`, that filter is off and commands make their own connections. On macOS and Windows they then receive the proxy setting only as the variables `HTTPS_PROXY`, `HTTP_PROXY` and `NO_PROXY`. A program that ignores those variables connects directly and bypasses your proxy.